**Q: Our school uses OpenSciEd. Does that change what Anthropic's differentiation skill puts in the tiers?**

It does. When OpenSciEd (OSE) use is confirmed, the science reference of the `k12-lesson-differentiation` skill makes three more elements non-negotiable across all tiers:

- **Consensus model.** All tiers contribute to and revise the class model. Below gets a partial model template, At gets a blank model, and Above extends the model to account for an additional case.
- **Driving question board (DQB).** All tiers add to it and reference it.
- **CER structure.** The claim-and-evidence explanation is consistent across tiers, and only the frame support differs. Below gets a sentence support, At gets the prompt only, and Above adds a counter-argument and rebuttal.